# Worked example: two teams and a new start URL

A company runs Claude Desktop on 3P with Amazon Bedrock and uses in-app AWS sign-in, so staff authenticate through IAM Identity Center from inside the app. Its engineers and its analysts need different Amazon Bedrock permissions.

**Separating the teams.** A single managed configuration cannot give the teams different access, because every user of one configuration signs in to the same AWS account and assumes the same permission set. The administrator therefore builds two configuration profiles. Both carry all four `inferenceBedrockSso*` keys, but the value of `inferenceBedrockSsoRoleName` differs: one profile names the engineers' role and the other names the analysts' role. Each team receives its own profile.

**Checking each profile.** On a test device, the administrator adds a model to the **Models** list before doing anything else, since in-app AWS sign-in cannot discover models automatically. Clicking **Test connection** then completes the AWS sign-in where one is needed and sends a brief request to a listed model by way of the app's Claude Code runtime. A deployment based on a named AWS profile would be tested the same way.

**Changing the start URL later.** Some months on, the company deploys a new value for `inferenceBedrockSsoStartUrl` in both profiles. The administrator tells staff to expect the AWS sign-in page again. At the next launch the app finds no stored token for the new URL, so it shows the sign-in page to users who had already signed in under the old one.